**Keeping an agent out of one directory**

Everything under `/system/` on Hana's build machine is off limits to the maintenance agent she runs with the Python Agent SDK. So far she has relied on a sentence in the prompt asking Claude to stay away, and she wants her own code to enforce the rule.

A `can_use_tool` handler does this. It is an async callback, passed in `ClaudeAgentOptions`, that receives the tool name and its input. Returning a `PermissionResultDeny` blocks the call. The handler below refuses any `Write` or `Edit` whose `file_path` starts with `/system/`, supplying a `message` and `interrupt=True`, and lets other calls through. `Write` and `Edit` must not appear in `allowed_tools`, because allow rules approve calls before the handler runs.

```python
from claude_agent_sdk import ClaudeAgentOptions
from claude_agent_sdk.types import PermissionResultAllow, PermissionResultDeny


async def guard(tool_name, input_data, context):
    if tool_name in ["Write", "Edit"] and input_data.get("file_path", "").startswith("/system/"):
        return PermissionResultDeny(
            message="System directory write not allowed", interrupt=True
        )
    return PermissionResultAllow(updated_input=input_data)


options = ClaudeAgentOptions(can_use_tool=guard)
```